**Go and C# method names for streaming Claude and keeping the full result**

*One service in Go, one in .NET. Both need long Messages API responses, and both only use the completed message.*

In the Anthropic Go SDK, start the stream with `.NewStreaming()` and gather its events with `message.Accumulate()`. You end up with the same `Message` that the non-streaming `client.Messages.New()` gives you.

In the Anthropic C# SDK, the pair is `.CreateStreaming()` to stream and `.Aggregate()` to collect, and the result is identical to what `client.Messages.Create()` returns.

For both languages, the streaming call keeps the HTTP connection alive with server-sent events. That is especially useful for large `max_tokens` values, where the SDK requires streaming to avoid HTTP timeouts.